A hobbyist building an animal trivia app tests each prompt change by pasting statements into a chat window one at a time and copying the replies into a notes file. The Claude Cookbook recipe "Building evals" (published March 3, 2024) replaces that routine with a small Python helper built on the `anthropic` SDK. An eval is a set of test inputs, each paired with a golden answer to compare against. The `get_completion` function sends the messages through `client.messages.create` and returns the text of the first content block. A list comprehension then runs it over every item.

```python
from anthropic import Anthropic

client = Anthropic()
MODEL_NAME = "claude-opus-4-8"

def build_input_prompt(animal_statement):
    user_content = f"""You will be provided a statement about an animal and your job is to determine how many legs that animal has.
<animal_statement>{animal_statement}</animal_statement>
How many legs does the animal have? Return just the number of legs as an integer and nothing else."""
    return [{"role": "user", "content": user_content}]

eval = [{"animal_statement": "The animal is a snake.", "golden_answer": "0"}]

def get_completion(messages):
    response = client.messages.create(model=MODEL_NAME, max_tokens=5, messages=messages)
    return response.content[0].text

outputs = [get_completion(build_input_prompt(question["animal_statement"])) for question in eval]
```